Rows 10 and 11 of the decision table in the Compliance API's daily Security posture check follow the placeholder rules. In row 10 the endpoint's response has an attestation, but you stored no Activity Feed activity for the control, or only ones older than `attested_at`. In row 11 `status` is `failed`, `current_value` is `null`, and your newest stored activity is absent or not `control_failed`. Read the feed again. Store and flag a placeholder, a stand-in record, only if nothing arrives within 15 days, the reach of the daily re-read. An organization's first run is the exception: store it at once, without review.